Every Monday an operations analyst rebuilds the same margin calculation, pastes it into slides and sends it round. He would like the calculation defined once and the weekly analysis to arrive without the manual routine.

The Millentic connector lets Claude do more than build Interfaces, which are Millentic's internal apps. Claude can also create and edit the rest of a Millentic setup, namely:

- saved queries and models, which keep business logic in one place
- dashboards
- scheduled automations
- forms
- reports, which deliver recurring analysis

For the analyst, a saved query or model is where the margin logic would live, and a report is the resource intended for analysis that recurs. Because Claude can edit these resources as well as create them, he can also ask for later adjustments through the connector.